**Letter to a new teammate maintaining our Claude integration**

Welcome. You will find comments in our history that mention "prefill", so here is the background. A prefill is a partial assistant message that Claude continues from, and Claude 4.6 and later models and Claude Mythos Preview reject it on the last assistant turn. Teams commonly used it for five things: controlling output format, eliminating preambles, avoiding bad refusals, continuing partial responses, and context hydration with role consistency (periodically refreshing what Claude knows and who it is playing). All five have a migration path, and much of our steering now lives in ordinary instructions.

Format is the clearest case. When you need a new report shape, begin by describing it to Claude in the prompt. Newer Claude models can reliably match complex schemas when told to, especially with retries in place, and our client already retries.

Instructions also decide how eager the agent is. Our dependency-audit bot on Claude Opus 4.6 should report findings and leave files alone, so its system prompt carries this block:

```text
<do_not_act_before_instructions>
Do not jump into implementation or change files unless clearly instructed to make
changes. When the user's intent is ambiguous, default to providing information, doing
research, and providing recommendations rather than taking action. Only proceed with
edits, modifications, or implementations when the user explicitly requests them.
</do_not_act_before_instructions>
```

The lint-fixing bot runs on the same model with the opposite block, `<default_to_action>`. That one tells Claude to implement changes, to infer the most useful likely action when a request is unclear, and to use tools to find missing details instead of guessing. Check which block a bot carries before you file a bug about it being too passive or too bold.